The StockPilot system prompt, in Anthropic's Code with Claude 2026 workshop on decomposing an inventory agent, started at 402 lines. In the workshop's measured decomposition it shrank to 15 lines, accompanied by 400 lines of skills, which are instructions the agent reads on demand. The workshop stresses that the knowledge didn't shrink, since 402 prompt lines became 400 skill lines. What changed is when those lines are in context.